Writing the README for a home-brewed comic-script assistant, a hobbyist types "conversations disappear when you close the tab." The guess comes from noticing that the live typing fragments never turn up in history.

The sentence is wrong for Claude Managed Agents (beta). Preview events from event deltas are indeed never persisted, but sessions are stateful resources, and their transcripts persist until you delete them. The endpoints `/v1/agents`, `/v1/sessions` and `/v1/environments` are not eligible for zero data retention (ZDR). One exception exists: self-hosted Managed Agents under Legacy ZDR.

An accurate README says that each session's transcript stays until it is deleted. If the hobbyist wants old scripts gone, the app has to delete them itself, because closing the stream connection leaves the transcript in place.